**Requests fail after starting a background session from another directory**

Dispatching into a repository with `@<repo>` in Claude Code's agent view (research preview), or running `claude attach` on a stopped session from a different directory, can leave that background session unable to complete its requests. The cause is the directory: when a session is dispatched, woken, or restarted from somewhere other than a particular folder, Claude Code holds back your gateway `ANTHROPIC_BASE_URL` from it. The session reports this with a message that names the folder in question and reads `No LLM gateway`.